A drag-and-drop workflow builder lets customers attach any Claude model to a step, and the developer wants to grey out the options a model can't handle. The `capabilities` object that the Claude Models API returns for each model supplies the data:

- `thinking.types.disabled`: accepts turning thinking off
- `thinking.types.between_tools`: accepts turning off up-front thinking
- `server_tools`: accepts web search or code execution
- top-level `code_execution`: code that Claude runs can call the request's other tools
- `async_tools`: a slow tool call can be answered at once, with its result sent later

The builder still needs error handling on enabled options. For thinking types, server tools and async tools, `supported: true` is no guarantee. An effort level the model disallows with that thinking setting, an organization setting such as disabled web search, or HIPAA readiness in the case of async tools can each make the request fail.